In-house counsel using the product-legal plugin from Anthropic's `claude-for-legal` repository work from practice-level context only, without per-matter separation. A user in private practice gets that separation enabled during the cold-start interview that runs on first use, and it can also be enabled by editing the practice-level CLAUDE.md under the heading `## Matter workspaces`. Unless one of those two things happens, the feature stays in its default state, which is off. The plugin calls this feature matter workspaces.